**Q: My understanding is that Claude Code Action picks its branch based on where I trigger it. Is that right?**

Yes, the branch depends on where the trigger happens, and Claude Code Action covers three cases. Triggered on an issue, Claude always creates a new branch for the work. On an open pull request, it always pushes directly to that pull request's existing branch, so its commits land alongside the ones already there. A closed pull request leads to a new branch, because the original one is no longer active. The action's documentation calls this behavior "Smart Branch Handling".